Custom Roles in Claude Enterprise let admins set a default model by role, so new conversations for that role start on a model different from the organization's default. The path is Organization settings > Roles > select a role > Models tab. One example setup makes Claude Opus the org default and Claude Fable the default for research and analysis roles.